# Decision guide: a Claude Code self-hosted session reports a missing branch

Use this guide when a session in a Claude Code self-hosted environment (public beta, Team and Enterprise plans) fails with `couldn't be found in the remote repository` or `couldn't find remote ref`. Runners before v2.1.314 said the branch `no longer exists on the remote`, and the same steps apply. A runner is the process in your network that executes the session.

**First question: is the branch on the git host?** Search for the name exactly as the message spells it.

- **No, it was never pushed:** push it.
- **No, it was deleted after a merge:** restore it from its pull request.
- **Yes, and you don't administer the runner:** send the administrator the full message and say that the branch exists.

**Second question, for administrators when the branch exists: who fetches it?**

- **A `checkout` hook**, which runs in place of the runner's clone. One of its git commands may write `couldn't find remote ref` to stderr before the hook exits non-zero. Fix the ref or remote that command uses. The revision the session requested arrives in `CLAUDE_RUNNER_REPO_REF`.
- **The runner itself**, when there is no hook. If a `--git-host-rewrite` applies to the repository, make sure the rewritten host has a branch of the same name, and push it there if not.

**Third question: is the runner older than v2.1.301?** Those versions also reported other failures as a deleted branch when the error output included `couldn't find remote ref`. Upgrade so that a different failure shows its own error.

A retry before the fix fails identically. After the fix or upgrade, send the session a new message or start a new session from a pushed branch.